Keeping an agent's subagents and sessions working across a redeploy from self-hosted Claude Managed Agents 0.20.0 to an earlier release can require a type change. The safe value for the `multiagent` type is `coordinator`, and it has to be set before 0.20.0 is stopped. Where an agent has no subagents at all, deleting `multiagent` replaces the type change. The agents affected are those using `multiagent_20261001`, which leads the earlier release to turn away their sessions or discard their subagents.